Whether a customer must ask for records of Anthropic staff viewing its content depends on what the organization already has. With Enterprise Data Controls or Enterprise Frontier Safeguards, no request is needed: certain steps in a workspace switch recording on for that workspace on Claude Platform, Claude Platform on AWS or Claude Models on Google Cloud (Anthropic managed). Organization-wide enablement starts with the Anthropic account representative, after which Anthropic checks the eligibility criteria and turns on Access Transparency for the organization.